Every `GET` request and every validation request to Anthropic's Plugins API draws on one shared allowance of 300 requests per minute. That allowance belongs to the organization where the key was created, or to the parent organization when the key has none of its own. Calls to `GET /v1/organizations/plugins/{plugin_id}/versions/{version}`, the Get Plugin Version endpoint for Claude Enterprise organizations, count against it alongside the other reads and validations.